Copying an ID that starts with `rlg_` into a Claude workspace rate limit update is a mistake: that ID sits nested inside the `group` object of a Rate Limits API entry. The update needs the `id` at the top level of the entry that the organization endpoint returns. In the Anthropic Python SDK, it goes first in the `update` call, where it serves as `rate_limit_id` for Set Workspace Rate Limits (unavailable on Claude Platform on AWS):

```python
client = anthropic.Anthropic()

entry = client.organization.workspaces.rate_limits.update(
    "rlt_01NwFawrTvAijwqn8AjKVBPS",
    workspace_id="wrkspc_01JwQvzr7rXLA5AGx3HKfFUJ",
    limits=[{"type": "requests_per_minute", "value": 2000}],
)
```